Where was Box taking its product plans, and which Anthropic model was on display when it talked about them? A procurement analyst at a logistics company asks this while compiling background notes on vendors. The webinar "AI agents in the Enterprise: Leadership lessons and demos from Box and Anthropic" addresses both halves of the question.

On the model side, the session showed the latest innovations with Sonnet 3.7 in action, with "latest" meaning as of the time of the webinar. On the vendor side, it covered how Box was reimagining its roadmap to focus on enterprise AI agents. Ben Kus, CTO at Box, was a featured speaker, alongside Michael Gerstenhaber and Barry Zhang of Anthropic. The analyst can watch it on demand on claude.com and record Sonnet 3.7 as the model version named for the session.